Priya maintains an internal Claude Code plugin for her logistics team. She edits the address of the service the plugin talks to, saves the file, and sees no change in behavior.

The `mcp-integration` skill in the plugin-dev plugin (GitHub repository anthropics/claude-plugins-official) explains why. A plugin can bundle MCP servers, which use the Model Context Protocol to expose external services as tools. According to the skill, these servers start automatically when the plugin is enabled, and the connection is established before the first tool use. Nobody has to launch them by hand. Configuration changes are different, because a restart is required before they take effect. After saving her edit to the plugin's `.mcp.json`, Priya needs to restart Claude Code so that the new address is used.